**Q: We're moving part of our workload to Managed Agents. Do refusals stop being something we need to think about there?**

No. A refusal, where Claude declines a request, can appear in Managed Agents, and it can also appear in batches, threads and compaction on Claude Platform. How the refusal shows is described for each of those four contexts individually, so handling written for one of them should be checked before you rely on it in another. The Refusal responses reference covers all four, together with the fields of a refusal and when it arrives. Read the Managed Agents part for your migration, plus the parts for any of the other three that you use.